**Q: My MCP server returned errors on `server/discover` this morning. I've fixed that, yet Claude Code still won't upload or download files and says nothing. Is something stuck?**

Possibly. If your server responded to `server/discover` in the last day with an error that stops file transfers, no file moves and Claude shows no error. The fix is to wait a day and then start a new session.

Other causes give the same silent result, so rule them out in the meantime: an unmet requirement such as a connector that wasn't added from your Connectors Directory listing, print mode (`claude -p`), a sign-in to another organization, or a set `DISABLE_TELEMETRY`, `DO_NOT_TRACK`, or `CLAUDE_CODE_DISABLE_NONESSENTIAL_TRAFFIC` variable.